An insurance broker's intranet is written in PHP and its back-office jobs in Java. A developer copies `claudeProjectId` from the Java job into a PHP page that labels Claude spend, and the casing is wrong for that SDK.

The task is joining a Usage and Cost Analytics API row (grouping by project is a beta for Claude Enterprise organizations with project tag access) to a name from Get Chat Project Usage or Get Project Usage in the Claude Enterprise Analytics API. The three fields are spelled per language:

| API field | Java | PHP | C# and Go |
| --- | --- | --- | --- |
| `claude_project_id` | `claudeProjectId` | `claudeProjectID` | `ClaudeProjectID` |
| `project_id` | `projectId` | `projectID` | `ProjectID` |
| `project_name` | `projectName` | `projectName` | `ProjectName` |

PHP capitalizes both letters of `ID`, while Java writes `Id`. The name field is identical in those two languages.